**Effort `high` as a substitute level in Claude Code**

Effort `high` is the level Claude Code sends in place of a higher one when thinking is turned off on the Anthropic API and the model is one that Claude Code knows doesn't accept that combination. Opus 5 is such a model. Effort levels control how deeply a model reasons, and `xhigh` is an example of a level above `high`. Thinking can be turned off with this setting:

```json
{
  "alwaysThinkingEnabled": false
}
```